**Step by step: from a text question to a chart question in Rust**

Start from the smallest complete program for the Claude API's Rust SDK (the `anthropic` crate, in beta). `MessageCreateParams::new` takes the model first, the messages second and `max_tokens` third.

```rust
use anthropic::Client;
use anthropic::types::messages::{MessageCreateParams, MessageParam};

#[tokio::main]
async fn main() -> anthropic::Result<()> {
    let client = Client::from_env()?;
    let params = MessageCreateParams::new(
        "claude-opus-5-6",
        [MessageParam::user("What is the capital of France?")],
        16000, // max_tokens
    );
    let message = client.messages().create(&params).await?;
    println!("{}", message.text());
    Ok(())
}
```

**Step 1: replace the text with a picture and a question.** Given the raw bytes of a PNG chart, build the user turn from two content blocks. The SDK performs the base64 encoding, so pass the bytes as they are.

```rust
MessageParam::user([
    ImageBlockParam::from_bytes(bytes, Base64ImageSourceMediaType::Png).into(),
    ContentBlockParam::text("Which quarter had the highest sales?"),
])
```

If the chart lives in a PDF, `DocumentBlockParam::from_pdf_bytes(bytes)` builds the block and encodes it in the same way.

**Step 2: measure the request.** The params you already hold convert into token-counting params, so nothing is rebuilt:

```rust
client.messages().count_tokens(MessageCountTokensParams::from(&params))
```

**Step 3: ask a follow-up.** Append Claude's reply and then the new user turn:

```rust
let params = params
    .add_message(message)
    .add_message(MessageParam::user("By how much did it beat the next one?"));
```

Inspect the reply before appending it. A reply that came back empty, one that was refused, or one that was cut off in a tool call must stay out of the history.